Assuming that everything in the bucket vanishes after a month, a developer on a crossword-hint app starts sketching a weekly job to copy out the replies her team writes about flagged cases. The bucket is her company's customer-owned storage for Enterprise Frontier Safeguards (EFS, in beta), which keeps a Claude workspace's Sealed Safety Data in her own Amazon S3 account.

Her assumption holds for only some files, because the lifecycle rules in the setup file go by file type. The short period covers Transcripts and Safety Case summaries: they expire after 28 days, and their earlier versions are deleted 3 days later. Her team's responses belong with the other Safety Case files, which expire after 2,555 days, about 7 years. An earlier version of one of those files also stays for 2,555 days, counted from the moment it stops being current.